"Registry validation failed for package" is an error that can appear when publishing a package-based Model Context Protocol (MCP) server to the MCP Registry, which is currently in preview. The fix is to ensure that the package includes the ownership-verification marker required for its package type. That marker differs between types: npm uses `mcpName` in `package.json`, while PyPI and NuGet use an `mcp-name: <server-name>` line (or HTML comment) in the package README. OCI and MCPB packages have their own verification mechanisms.